"Cowork isn't enabled for your organization" is a message that can appear under **Settings > Cowork** in Claude Desktop. It means the organization has turned off Claude Cowork, the feature in which Claude carries out a described task step by step. On legacy accounts, whose message box would otherwise show **Chat** and **Cowork** as separate options, those options are hidden as a result. The fix is to ask an admin to turn Cowork on.